At a whiteboard, a backend engineer is sketching a system in which AI handles a long job with many parts. She cannot decide how to arrange the pieces, and she wants to know which arrangements have worked for other teams and under what circumstances.

The webinar "How Anthropic and Asana transform work at scale with AI agents," available on demand on claude.com, covers this under the topic "Agent architecture in practice." It presents design patterns that work, and it names orchestrator-worker models as one example. The webinar also covers when to use each approach, which addresses the engineer's actual problem of choosing among designs. Its speakers are Tony Chang, AI Studio Product Lead at Asana, and Janak Sevak of Applied AI at Anthropic. She can watch it and compare her sketch with the patterns discussed.